Plain `null` in a response's `diagnostics` field is ambiguous until the request that produced it is examined. Claude API cache diagnostics returns it in three situations: the request omitted the `diagnostics` object, the request passed `previous_message_id: null` as on a first turn, or a comparison found that nothing diverged before the last cache breakpoint. Only the third says anything about whether two requests matched. A developer should confirm that a real response `id` was sent as `previous_message_id` before reading `null` as "no divergence."